Reading and updating a general ledger, the main record of a business's transactions, is something Claude can do in QuickBooks with the right setup. That ability comes with the Intuit QuickBooks plugin, and it is one of the ways the plugin differs from the older QuickBooks connector. The other differences are a set of skills for common bookkeeping tasks and the use of a new Intuit QuickBooks connector. Users in the United States can get the plugin on any Claude plan, on web and desktop.